# Code review: a streaming handler that runs tools too eagerly

This review covers a Python SDK handler for the Claude API. Its `tools` list defines tools with `"eager_input_streaming": True`, which enables fine-grained tool streaming: input is sent without server-side buffering or validation. One tool in the list is a strict tool. Here `run_tool` is the application's own function.

```python
with client.messages.stream(
    max_tokens=1024,
    model="claude-opus-5-6",
    tools=tools,
    messages=messages,
) as stream:
    for event in stream:
        if event.type == "input_json":
            print(event.partial_json, end="", flush=True)
    final_message = stream.get_final_message()

for block in final_message.content:
    if block.type == "tool_use":
        run_tool(block.input)
```

**What is correct.** The loop reads `partial_json` from `input_json` events, and `get_final_message()` followed by `block.input` on `"tool_use"` blocks is the way to obtain the assembled input.

**Comment 1: the stop reason is never checked.** A strict tool call's block can be left open with its input cut short. Run that tool only when the stop reason is `tool_use`. If a block is open, do not include it in the following request.

**Comment 2: truncation is unhandled.** With `max_tokens=1024`, consider what happens when the limit is reached. A response ending with the `max_tokens` stop reason can leave a parameter unfinished, and `run_tool` should not receive that incomplete value.

**Comment 3: check the client's headers.** If it still sends the `fine-grained-tool-streaming-2025-05-14` beta header, every tool lacking `eager_input_streaming` also streams unbuffered. The per-tool field supersedes that header, so prefer it. While the header remains, set the field to `False` on any tool that must keep buffered streaming.